Tomasz freelances on small PHP sites and has just added a PHP plugin to Claude Code. Now he wonders whether he has to learn special commands or phrase requests differently to get any benefit while refactoring a client's contact-form code.

According to the listing for PHP LSP, he simply works with his PHP files as normal. Once the plugin is installed, Claude automatically gains enhanced PHP intelligence and uses the language server for better code understanding, accurate suggestions and reliable refactoring assistance. The language server is Intelephense, which the plugin integrates into Claude Code.

The condition is that Intelephense is installed globally, which the plugin requires:

```
npm install -g intelephense
```

With both in place, Tomasz can carry on with the contact-form refactor the way he usually would.